**What to restart once the gateway certificate is renewed**

Recreating the certificate authority and gateway key isn't the last step of a renewal for the self-hosted Claude Managed Agents egress gateway, the proxy that Kubernetes sandboxes use for internet access. Both the servers and the gateway need a restart afterward, and they live in different namespaces. For the gateway, run `kubectl -n cma rollout restart deployment/cma-egress`. Before that, restart the deployments labeled as servers with `kubectl -n cma-server rollout restart deployment -l anthropic.com/role=server`.